**The `by_tenant_admin` field on `user.seat_tier_changed`**

`by_tenant_admin: true` is carried by the Claude for Government Compliance API's `user.seat_tier_changed` activity when the change was made by a tenant administrator who isn't one of the organization's Primary Owners. It came with release 2026.11.12.1, which let tenant administrators change a Primary Owner's seat tier. That ability doesn't extend to an organization that manages its own billing account.